**Q: A friend told me about Vocal Remover, the MegaScenes plugin for Claude. I sing in a cover band and I'd love backing tracks to rehearse with, but I assumed it's strictly a karaoke thing. Am I right?**

Karaoke is only one of four uses that MegaScenes names. Vocal Remover splits a song from your MegaScenes library into the instrumental and the vocals, and its listing in the Claude marketplace calls these "two files for karaoke, covers, practice and remixes." Covers and practice are both on that list, so rehearsing with a cover band fits the purposes MegaScenes gives for the plugin. Apart from the two-file split, the plugin can also divide a song into six stems, meaning six separated parts of the recording.